The Code Modernization Playbook, an Anthropic guide for IT and engineering organizations, argues that modernizing code and releasing new features are not an either-or decision. After listing tradeoffs such as maintaining legacy systems versus upgrading them, it tells readers: "You don't have to choose between code modernization and shipping your next great feature." This is Anthropic's claim in the guide.